**Delete encryption key** is the Claude Console action that deletes Claude's record of a customer-managed encryption key (CMEK). The record is the pointer to the key in your key management service, and deleting it is separate from deleting the key itself. The action is allowed only while no workspace uses the key, and archived workspaces count as using it. It can't be undone.